Elena designs mobile interfaces and shares many screenshots with Claude Code in her kitty terminal. Scrolling back through a session, she couldn't tell which image belonged to which comment, so she kept an image viewer open beside the terminal.

Claude Code 2.1.353 (December 18, 2026) added image thumbnails to the fullscreen transcript in Ghostty and kitty, except on third-party providers. In fullscreen, Elena sees a small preview in the transcript and clicks it to enlarge it.

Her teammate in Ghostty prefers a text-only transcript and turns thumbnails off with an environment variable:

```bash
export CLAUDE_CODE_IMAGE_THUMBNAILS=0
```

Version 2.1.354 (December 21, 2026) added thumbnails to the fullscreen transcript in iTerm2 3.7.9 and later, except in tmux and on third-party providers.